A `3xx` response from a Claude Managed Agents webhook endpoint is an auto-disable trigger. Anthropic's delivery never follows redirects, so the first such response disables the endpoint immediately, with no retry. The endpoint's `disabled_reason` then reads `auto-disabled: endpoint URL returned a redirect (3xx)`. The endpoint can be turned back on from the Console, but events emitted in the meantime are not replayed.